An operations manager at a sports broadcaster has a mixed list for the afternoon. He needs to look at viewer playback data, check how the ads did, see where some encoding work stands, test a stream and follow up on an open support request with his video vendor, Bitmovin. He wonders how much of it he can handle from Claude.

According to Bitmovin's listing in the Claude marketplace, the Bitmovin connector covers each of these tasks. It lets users in Claude analyze Observability data, get insights on ad performance, stream video with Player, manage Encoding jobs, run Stream Lab tests and manage support tickets. Bitmovin presents the connector as "Your entire Bitmovin platform, now in Claude," and adds that these tasks are not the full set, closing its list with "and much more."